**Skill scanning (Claude Enterprise)**

Skill scanning is a feature of the Claude Enterprise plan. When it's on, Claude checks each third-party skill and plugin that users upload or edit for malicious content before the item can run. Three kinds of organizations can't use it: those with customer-managed encryption keys (CMEK), those with zero data retention (ZDR), and those with HIPAA configurations. Its setting is named **Skill and plugin security scanning**.